The Teamtailor plugin for Claude answers questions about hiring data stored in Teamtailor. A user can ask about their open jobs and see how candidates move through each stage of a recruitment pipeline. For an individual candidate, the plugin provides quick summaries of three things: the profile, the application and the activity history.